**Questions about Claude apps gateway boot warnings and Claude Desktop's Code tab**

*My policy has `cli` and `desktop`, and the gateway warns at boot. Is the deployment broken?*

No. A Claude apps gateway that finds `cli`, the legacy key for Claude Code settings, in a policy that also has a `desktop` key prints a warning and starts anyway.

*My `cli` block denies `Read(./.env)`. Why can someone still read that file in the Code tab?*

Under `cli`, Claude Desktop's Code tab receives only the derived settings, and a scoped rule of that kind doesn't stop a user there. The rule is enforced in the terminal, the VS Code and JetBrains extensions, and the Agent SDK.

*Doesn't `serve_to_desktop: true` solve that?*

It is a legacy mechanism for offering a policy's `cli` settings to the Code tab. When Claude Desktop connects through `bootstrapUrl`, the setting has no effect.

*What does a warning that mentions `serve_to_desktop` mean?*

For policies that use `cli`, it means those settings aren't getting to the Code tab.

*How do I get the tab covered?*

Rename the blocks from `cli` to `code`, the recommended key, once users' machines meet the conditions for applying `code` settings in the Code tab. Any `serve_to_desktop` line should be deleted in the edit that does the renaming. The `code` key needs Claude Code v2.1.296 or later on the gateway server.

*I'm staying on `cli`. Can I make the warning stop?*

Yes. Set the key to `false` next to `cli` in a policy in `gateway.yaml`:

```yaml
managed:
  policies:
    - match: {}
      cli:
        permissions: { deny: ["Read(./.env)"] }
      serve_to_desktop: false
      desktop: {}
```